Counsel need a fast signal of which citations to verify before asserting them in objections or filings. Origin tags on each rule reference, case, statute and regulation give that signal. Citations marked `[web search — verify]` or `[model knowledge — verify]` (recalled from training data) are said to carry higher fabrication risk and come first for checking. Connector results show `[Westlaw]`, `[CourtListener]`, `[Trellis]`, `[Descrybe]` or the MCP tool name, and citations from the user show `[user provided]`. Anthropic's claude-for-legal `/subpoena-triage` skill requires these tags and forbids Claude from stripping or collapsing them.